Cache writes, the charges for storing a prompt prefix in Claude's prompt cache, cost more than base input tokens. Across Anthropic's model price list, a write to the 5-minute cache works out to 1.25x the base input price, and a write to the 1-hour cache works out to 2x. Claude Opus 5.6 shows the pattern in USD per million tokens (MTok): base input is $4, a 5-minute cache write is $5, and a 1-hour cache write is $8.